**Getting Claude from the Apple App Store**

Putting the power of AI "right in your pocket" was how Anthropic pitched a mobile way to use Claude when it told users about its Consumer Terms of Service update of May 1, 2024. The distribution channel was the Apple App Store, and the platform was iOS. The product that the notice reported as available was the Claude iOS app.